**Code execution container versus prompt cache**

*Claude API, code execution tool. Prompt cache gets invalidated. Does that touch container state?*

No. The state of the code execution tool's container is independent of the prompt cache, so treat them as two separate things. A cache hit or miss tells you nothing about the container, and the container's state doesn't decide whether your cached prefix is valid.

Code execution does meet caching in one other place. It is a server tool, so when your request already has at least one `cache_control` marker, the API automatically puts a 5-minute cache breakpoint on the tool's result before the next iteration of the agentic loop. That breakpoint concerns the prompt prefix, not the container.